**I work in Claude Code rather than Cowork. What are the steps to install Claude for Legal, and how do I keep it current?**

Add the marketplace first, giving it either the absolute path to your copy of the anthropics/claude-for-legal repository or a GitHub URL. Then install the plugins that match your practice:

```bash
/plugin marketplace add <path-to-this-repo>
/plugin install commercial-legal@claude-for-legal
```

Restart Claude Code after installing. Each plugin you installed then needs its own setup run, called the cold-start interview, so three plugins mean three interviews. For the commercial plugin the command is:

```bash
/commercial-legal:cold-start-interview
```

To update later, run `/plugin update`.